# Questions About Managed Agents Session Files in the C# SDK

**Which files can I retrieve from a session?**
In Claude Managed Agents (beta), listing by session and downloading the results saves what the agent put in `/mnt/session/outputs/`.

**How do I limit a file listing to one session?**
Set `ScopeID` to the session's ID and include the beta value it depends on:

```csharp
var files = await client.Beta.Files.List(new()
{
    ScopeID = session.ID,
    Betas = ["managed-agents-2026-04-01"],
});
```

Walk the results with `await foreach (var file in files.Paginate())`. Leaving out `Betas` is a mistake here, because `ScopeID` requires `managed-agents-2026-04-01`.

**Should I download every listed file?**
No. Check `file.Downloadable` first and move on unless it is `true`. For the rest, fetch by ID and copy the content to a file stream, where `path` is a local path you built:

```csharp
if (file.Downloadable != true) continue;
using var download = await client.Files.Download(file.ID);
await using var target = File.Create(path);
await (await download.ReadAsStream()).CopyToAsync(target);
```

**What name should the local copy have?**
Use `file.ID`. The value in `file.Filename` comes from the agent or the uploader, so keep it out of the path. A layout such as `Path.Combine("session_files", session.ID)` for the directory, with the ID as the file name, works well, and the original name can be logged beside it.

**The session is idle but my file isn't listed. Is it lost?**
Not necessarily. Listing can lag the idle state by a few seconds, so repeat the `List` call when an expected file is missing.